**Handoff notes for an incoming administrator: risk detection**

Welcome to the role. You are inheriting administration of our self-hosted Claude Managed Agents server, including risk detection, the feature that runs checks to review agent sessions. Here is what you need to know about its cost.

Start with the rhythm of the checks. Coverage happens in two stages. The very first check looked back across 28 days of sessions. Since then, a check runs daily and reviews only the sessions that are new or have changed since the check before it.

To see what a check cost, open the **Risk detection** page. As an administrator you will find the cost of the last completed check there. When someone asks what risk detection is costing us, that number is a good place to begin, as long as you explain that it covers a single check.

Spend is held in place by two things. One is in your hands: the set of agents selected for review. The other is a daily spend limit of $2,000 USD, measured at list prices, at which checks stop.

If you are asked to cut the cost, work on the first of those. Go through the agents currently selected for review, decide which ones can be left out, and select fewer of them. Afterward, compare the cost of later completed checks on the **Risk detection** page with the figures you noted before the change.